**When the provider caps requests at 200K tokens**

Dmitri manages Claude Desktop on third-party (3P) for an insurer whose provider rejects requests over 200K tokens. Large skills get saved, then their security scans fail. He would prefer that the app refuse them at upload.

Skill scanning can stay on the smaller limits: 100 KB per text file and 400 KB of text for skills, with plugins scanned in parts under 400 KB. Dmitri sets `supports1m` to `false` on each Claude Opus 5.5 and Claude Sonnet 5.5 entry in `inferenceModels`.

Timing matters for the newer models. He must also set it on each Claude Opus 5.6 and Claude Sonnet 5.6 entry before computers update to Claude Desktop 19.56994.0 or later, the version from which those models allow larger skills. Users' sessions and the model picker behave as if the entry didn't set `supports1m`.